Every December, a ski resort's Claude support chatbot hears the same questions all day: when the lifts open, what a day pass includes, where to park. The developer's logs show a fresh Claude API request for each one, and guests wait for answers that nearly match ones produced minutes earlier.

Caching in the resort's own HTTP service is the fitting measure. A real-time support chatbot is deployed as an API service, for example Python code wrapped with Flask or FastAPI, and caching is one of the characteristics that this service can have. Implementing it can improve response times and reduce unnecessary API calls. The developer adds the cache to the wrapper that accepts the guest's input and returns the Assistant response. It sits alongside two other characteristics the service could have: Server-Sent Events (SSE) for streaming, and context retention for guests who leave and come back.